**Which connectors Set Connector Request Block accepts**

Set Connector Request Block, in the Claude API's beta Connectors API for Claude Enterprise organizations, works only on a connector that the connector directory both lists and shows to the organization. For any other connector it returns `404`. A connector that the directory no longer shows can still be blocked by a different route: deny its Connector Request with `block`. The endpoint's path is `POST /v1/organizations/connector_request_blocks/{directory_connector_id}`.